**Tracking tokens, cost and time for a session**

Tokens for a Managed Agents session are reported as `input_tokens`, `output_tokens`, `cache_read_input_tokens` and `cache_creation`, which splits into `ephemeral_1h_input_tokens` and `ephemeral_5m_input_tokens`. Cost appears in `list_cost`, with a string `amount` and a `currency` such as `USD`. Web activity is counted in `server_tool_use` as `web_fetch_requests` and `web_search_requests`. These fields, plus `active_seconds`, make up the `usage` object returned by the Claude API's beta Get Session endpoint. For `duration_seconds`, read the separate `stats` object, which also has `active_seconds`.